The result of a WebFetch call in Claude Code isn't always the same kind of content, because it depends on the caller. A direct call by Claude yields an answer to the question Claude asked, whereas a call from the `web-fetch` subagent, which reads pages for Claude, yields the text of the page. Parsing code needs to accept either form, which matters for any `PostToolUse` hook that reads the `WebFetch` result.